Will a broken reply pick itself up again? The maintainer of a podcast show-notes generator assumed so. His Rust service streams Claude's notes to an editor's screen, and when a reply died after the third bullet he expected the client library to try again. It did not.

The Claude API Rust SDK does not retry a stream after it has started. An API error that occurs partway through arrives as `anthropic::StreamError::Event`, a variant that has a `kind()` method. In his loop the `?` passes that error straight up to the caller:

```rust
let mut stream = client.messages().create_stream(params).accumulate().await?;
while let Some(event) = stream.try_next().await? {
    if let Some(text) = event.text_delta() {
        print!("{text}");
    }
}
```

Any second attempt is therefore his own code's job. The service has to handle the error, decide what to do with the bullets already on screen, and call `create_stream` again if it wants a fresh set of notes.